**Q: My assumption is that connecting Claude through nCino Mortgage LO MCP doesn't give a loan officer more access than they already have, and that what it does gets logged. Is that right?**

That matches what the plugin's Claude marketplace listing says. According to the listing, every action taken through nCino Mortgage LO MCP runs against the user's existing permissions, so a loan officer working the nCino Mortgage pipeline from Claude acts with the permissions they already hold. The listing also states that every action is written to the audit trail. It sums up both points by describing the plugin as "permission-aware, and fully audited." The wording is "every action," so the claim isn't limited to one type of request.